**Does strict image sizing apply to the whole Claude Messages request?**

*I send a screenshot that I need click points from, plus a big logo for context. I don't want to fuss over the logo's size.*

You don't have to. `oversized_image` lives in the `transformations` field of each image block, and every block is judged by its own value alone. Leaving the field out gives `"downsize"`, the automatic resizing behavior. Mark just the screenshot:

```json
[
  {
    "type": "image",
    "source": { "type": "base64", "media_type": "image/png", "data": "..." },
    "transformations": { "oversized_image": "error" }
  },
  {
    "type": "image",
    "source": { "type": "base64", "media_type": "image/png", "data": "..." }
  }
]
```

An oversized screenshot now rejects the request, while an oversized logo is scaled down as usual.